Log lines from the self-hosted Agent Proxy for Claude Code go to standard error unless a file is chosen to receive them. Once a file is chosen, the proxy keeps appending to it, with no rotation and no size cap of its own, so an outside tool has to handle rotation, for example logrotate with `copytruncate`. The file is selected by putting its absolute path in the environment variable `SELF_HOSTED_AGENT_PROXY_LOG_FILE`.

```bash
export SELF_HOSTED_AGENT_PROXY_LOG_FILE=/path/to/logs/proxy.log
```